Bug reports keep reaching Elias about his open-source agent. Some users say folders they installed long ago are not picked up, and others working deep inside a monorepo say the instructions kept at the repository's top level are missed.

His agent supports Agent Skills, the open standard of directories containing a `SKILL.md` file, but scans only its native directory and `.agents/skills/`. Some implementations search more widely. They also scan `.claude/skills/`, at both project level and user level, for pragmatic compatibility, since many existing skills are installed there.

Other additional locations are ancestor directories up to the git root, which is useful for monorepos, along with XDG config directories and user-configured paths. Adding `.claude/skills/` may resolve Elias's first group of reports, and walking up to the git root addresses the monorepo complaint.